**Q: Suppose the ssh binary we pinned for Claude Desktop gets deleted. I expect the app just finds the next ssh on the PATH?**

A: Claude Desktop never runs another `ssh` program in place of the one pinned in `sshClientPath` (Claude Desktop 1.46388.1 or later). If the pinned program is missing, SSH connections fail on every platform. On macOS and Linux, they also fail when the program exists but can't be run. Windows has one exception: if the pinned program exists but can't be started, the app's built-in SSH client can still make the connection. That exception doesn't cover a missing file, so confirm that the path exists on each device that receives the setting.